**Is the beta roster for computer use identical across platforms?**

*I'm writing a compatibility check and was going to hardcode one list.*

One list won't cover every platform. Five models have the computer use tool in beta: Claude Opus 4.7, Claude Opus 4.6, Claude Opus 4.5, Claude Sonnet 4.6 and Claude Haiku 4.5. All five appear on the Claude API, Google Cloud (Anthropic managed and Google managed), Microsoft Foundry (hosted on Anthropic), Amazon Bedrock (bedrock-runtime) and Claude Platform on AWS.

Amazon Bedrock is narrower, with only Claude Opus 4.7 and Claude Haiku 4.5 in beta, and Microsoft Foundry (hosted on Azure) has just Claude Haiku 4.5. Each beta model also needs a header: `computer-use-2025-01-24` for Haiku 4.5 and `computer-use-2025-11-24` for the other four.